**Writing URL rules once for navigation and page requests**

Two places in a Claude browser agent can judge URLs: the URL policy, which the SDK runs for `navigate` calls, and your driver, which operates the browser. To avoid maintaining two rule sets, put the decision in one function that takes a URL and returns a boolean (`is_allowed` in Python, `isAllowed` in TypeScript), and call it from both. On the driver side, the place to call it is the request hook, which the automation library invokes ahead of each request when the driver supports interception. The browser toolset is in beta in the Python and TypeScript SDKs.